**Q: Besides the media itself, can a Zoom `@zoom/rtms` client tell me things like who is talking or when someone starts presenting?**

It can. The complete example in the partner-built Zoom plugin's RTMS SDK Quickstart registers five event callbacks on the client:

- `onJoinConfirm(reason)` confirms the join.
- `onParticipantEvent(event, timestamp, participants)` reports participant events, with a list of participants.
- `onActiveSpeakerEvent(timestamp, userId, userName)` fires when the active speaker changes.
- `onSharingEvent(event, timestamp, userId, userName)` fires when screen sharing starts or stops.
- `onLeave(reason)` fires when the session ends.

Watch the argument order: the active speaker callback begins with `timestamp`, whereas the participant and sharing callbacks begin with `event`.

```javascript
client.onActiveSpeakerEvent((timestamp, userId, userName) => {
  console.log(`Active speaker: ${userName}`);
});
```